**Q: I manage everything with Homebrew. If I install Claude Code that way, it keeps itself up to date, right?**

It doesn't. Native installations of Claude Code update in the background, but Homebrew installations do not auto-update. You can install with Homebrew like this:

```bash
brew install --cask claude-code
```

From then on, getting the latest features and security fixes is up to you. Run the upgrade command that matches the cask (Homebrew package) you installed. For the `claude-code` cask:

```bash
brew upgrade claude-code
```

If you chose the `claude-code@latest` cask, the command is:

```bash
brew upgrade claude-code@latest
```